**`file_upload` and `file_policy` defaults**

`file_upload` is a member of the browser toolset (beta in Anthropic's Python and TypeScript SDKs), and it is off by default. Its companion option is `file_policy` (TypeScript: `filePolicy`). When that option is absent, the SDK refuses every upload that gives a path or a document ID. To enable uploads, pass a `BetaLocalFilePolicy` in Python or a `BetaNodeFilePolicy` in TypeScript, configured with one upload directory that holds only the task's files.